Coverage of the Claude Tag API (beta, Claude Enterprise only) is partial. The API changes and audits settings for Claude Tag, which is Claude as a teammate in Slack, but some tasks stay in claude.ai. One such task is connecting a Slack workspace. The API also assumes that this connection exists: Claude Tag must already be set up with at least one Slack workspace or Enterprise Grid before the API is used.